**Session keys in a preserved thinking review**

Session keys determine which stored messages accompany a Claude API request. Shared keys and multiplexed users can cause a `thinking` block produced in one conversation to be replayed under another. On models with preserved thinking, such as Claude Mythos 5.2 and Sonnet 5.5+, a block's `signature` records the conversation that produced it, and the API requires what is sent to match. Session handling is therefore one of the areas read manually during the code review.